Workload Identity Federation is among the authentication options available for the Claude API when using the Anthropic Python SDK. The SDK's basic usage authenticates with an API key, passed as `api_key` to the `Anthropic` client or read by default from the `ANTHROPIC_API_KEY` environment variable, and Workload Identity Federation is another option alongside it.